**Deciding whether to hedge Claude API requests**

A hedged request is a second attempt that your code starts once a deadline passes, keeping whichever attempt finishes first. It targets the slowest tasks, such as those at p99. Four questions settle whether it fits.

*Is the operation safe to run twice?* If it is not, do not hedge. Both attempts may run, so the technique is reserved for work where a duplicate does no harm.

*Why are the slow tasks slow?* Hedging is expected to help mainly when the cause is sampling variance or a stall. When a task is slow simply because it is long, the second attempt will be long as well, and little is gained.

*How many tasks will reach the deadline?* Every one that does pays for another attempt, somewhat less if you cancel the slower of the two. The added cost therefore rises with the share of tasks that cross the deadline. Count that share in recorded tasks before choosing a value.

*Is the tail coming from the client or from rate limits?* Compare the SDK's timeout and retry settings with your latency target, and leave headroom under your rate limits. Without that headroom, retries after 429 errors can themselves become the slow tail.

If the operation is repeatable, the slowness comes from variance or stalls, few tasks hit the deadline and the client settings match the target, a hedge is a reasonable candidate to test on your eval.